One command was all that would separate attendees from their first routine, according to the description of the Code with Claude session on building a proactive agent workflow with Claude Code. A routine is what the description credits with making Claude Code proactive, able to read a repository and open a pull request before the developer's laptop is open. The command it names for that first step is `/schedule`:

```
/schedule
```